**Prompt evaluation**

Prompt evaluation is automated testing of a prompt written for Claude. It produces objective metrics that show whether the prompt is actually effective. Its subject is measurement, in contrast to prompt engineering, which covers the techniques for writing and improving prompts. With evaluation in place, a developer no longer has to guess whether a prompt works well.